Some applications want a failed Claude API call to surface at once, for instance because a job queue already reschedules it. The Anthropic TypeScript SDK would otherwise retry certain errors up to twice. Turning that off for a whole client takes a 0 in the constructor options, while a single call can get its own number through the second argument. Both places use the option named `maxRetries`.

```typescript
const client = new Anthropic({ maxRetries: 0 });

const params: Anthropic.MessageCreateParams = {
  max_tokens: 1024,
  messages: [{ role: "user", content: "Classify this ticket" }],
  model: "claude-opus-5-6"
};

await client.messages.create(params, { maxRetries: 5 });
```